**Where should the expected answers for my Claude agent's eval live?**

In the grader only. Reference answers, rubrics and expected outputs are the eval's ground truth, and they must not be reachable from the context of the model under test. Check each of these routes:

- They are not in its system prompt.
- They are not in a tool result it can read.
- They are not in a file its code-execution or bash tool can open.
- They are not in a fixture its container mounts.

The grader, which scores the output, needs this material. The model being scored should have no path to it.